**Is the end of a turn the end of the job?**

Not necessarily, when async tools are involved. In the Claude Messages API, a turn can close while a tool call is still in progress, and JSON returned at that moment may be followed by a different final answer. Before acting on it, look at the application's own list of running calls, or read a completion field that you added to the schema for this purpose. The caution applies to structured outputs used together with async tools.